**As an admin, how do I stop a nightly scheduled task that outlived its claude.ai project?**

Ask the user who owns the task to delete it in claude.ai. When the Compliance API's Delete project endpoint removes a project in the new projects experience (Claude Enterprise), it ends some of the project's scheduled tasks, but others can keep running afterward. A task that still fires after a successful delete is therefore known behavior and doesn't mean the delete failed. It helps to tell task owners about a planned deletion so they can check for leftovers. Classic projects behave differently: Delete project doesn't delete their Cowork scheduled tasks, and no Compliance API endpoint does, so there too the owner removes them in claude.ai.